# Exercise: where does the cache breakpoint go?

A research agent written in Python makes three kinds of Claude API requests. A breakpoint is a `cache_control` marker, and the cache matches the exact prefix up to it. Decide how each request should be cached.

**A.** A one-off classification call whose prompt opens with a different long document every time.

**B.** A compaction call (a fork, meaning a side computation sent as a separate request) with its own short system prompt and no tools.

**C.** A tool-loop request on Claude Fable 5.1 that ends with a `role: "system"` reminder carrying `clear_at: "next_user_message"`, under the beta `mid-conversation-system-clear-at-2026-08-21`.

## Solutions

**A: no breakpoint.** The prompt changes from its beginning. With the first 1K tokens different per request, nothing is reusable, and a marker would incur the cache-write premium for zero reads.

**B: restructure before marking anything.** A fork that differs from its parent in `system`, `tools` or `model` misses the parent's cache entirely. Copy the three values verbatim and move the compaction instruction to the end:

```python
fork = {
    "model": parent["model"],
    "system": parent["system"],
    "tools": parent["tools"],
    "messages": parent["messages"] + [
        {"role": "user", "content": "Condense the findings so far into a short brief."}
    ],
}
```

Summarizers and sub-agents follow the same rule.

**C: on the user turn before the reminder.** The reminder is the last entry, but it is not cache-eligible, and the API answers `cache_control` on it with a 400.

```python
messages[-2]["content"][-1]["cache_control"] = {"type": "ephemeral"}
```

The reminder renders for one turn and is cleared afterward. A cleared message costs no input tokens but remains part of the prefix, so it stays in `messages` on later requests.